**Claude Console or Admin API: where an administrator does the job**

Some administrative work on the Claude Platform happens on pages of the Claude Console, and some is scripted through the Admin API. Three July 2026 changes fall on different sides.

| Job | Where | Announced |
|---|---|---|
| Give a new API key an expiration | Console, API keys page | July 8, 2026 |
| Give a new Admin API key an expiration | Console, Admin keys page | July 8, 2026 |
| Export legacy Workbench data | Console banner, or **Organizational Settings** | July 17, 2026 |
| Manage people in a Claude Enterprise (claude.ai) organization | Admin API, beta | July 14, 2026 |

**Key lifetimes.** The expiration was chosen as part of creating the key, from a preset, a custom duration or **Never**. Existing keys were unaffected.

**Workbench exports.** The legacy Workbench at platform.claude.com/workbench was being sunset, with access ending August 17, 2026. Exporting mattered because saved prompts, variables and evals were not supported in the updated Workbench at platform.claude.com/playground.

**People management.** The beta was open to all Claude Enterprise organizations, and the header depended on the resource. These operations took no beta header:

- listing members and finding one by email address
- changing a member's role or removing a member
- sending and withdrawing invites

Managing groups, managing group membership and reading custom roles required `anthropic-beta: ce-user-management-2026-07-13`. A script that invites a new hire and later adds that person to a group therefore sends the header on the group request and needs none for the invite. The operation announced for custom roles was reading them.